**Q: First time touching this API. I have a `uprof_` ID and my app's client ID. What does the full unlink request look like, and what comes back?**

With Linked billing in Claude Platform OAuth (a Beta Service that can change and might not be suitable for production), the user profile ID goes in the path and your client ID goes in the body as `oauth_app_id`:

```bash
curl https://api.anthropic.com/v1/user_profiles/uprof_01HV9Z/unlink \
  -H "authorization: Bearer $ANTHROPIC_AUTH_TOKEN" \
  -H "anthropic-version: 2026-10-21" \
  -H "anthropic-beta: user-profiles-search-2026-08-30" \
  -H "content-type: application/json" \
  -d '{"oauth_app_id": "clid_01ABcDeFgHiJkLmNoPqRsTuV"}'
```

This cURL command sends a POST to the Claude API. `ANTHROPIC_AUTH_TOKEN` holds the access token of your app's operator service account. The response has a `revoked_connection_ids` field, and that list is empty if the profile had no active connection.